Scanning her test output, an analyst at a brokerage notices that "Billing Disputes" followed by a newline was marked wrong against "Billing Disputes". She also wants scores for each category instead of one percentage. The `evaluate` function in the Claude Cookbook guide "Classification with Claude" (May 19, 2024) addresses both in Python. It normalizes the true labels and the predicted labels with `.strip()` before scoring, then hands them to scikit-learn.

```python
from sklearn.metrics import classification_report, confusion_matrix

y_true = [label.strip() for label in y_true]
y_pred = [label.strip() for label in y_pred]

report = classification_report(y_true, y_pred, labels=labels, zero_division=1)
cm = confusion_matrix(y_true, y_pred, labels=labels)
print(report)
```

In this code `y_true` holds expected categories, `y_pred` holds the classifier's answers, and `labels` lists the category names. The printed report gives precision, recall, f1-score and support per category. The confusion matrix `cm` counts true labels against predicted ones.